**Allow network egress toggle and Claude Code cloud sessions**

**Allow network egress** is a toggle at **Organization settings > Capabilities**. With the unified HIPAA configuration applied, an Owner turns it on as the first step in allowing domains for Claude Code sessions in **Default** and members' other personal environments, accepting the notice if one appears. The domains allowed under it are also reachable by code execution in chat and Cowork. Values saved earlier apply again as soon as the toggle is on, so the Owner should check the rows under it right away and change unwanted values.